A game developer runs a Model Context Protocol (MCP) server on her own workstation over stdio, beside an agent that stays connected all day. Her workaround for learning about finished builds is a loop that asks the server again and again, although the two programs are already talking to each other.

The push delivery mode of MCP Events, an official extension in Beta, matches this setup. The client sends an `events/stream` request and holds it open as a long-lived request, and the server delivers events on it as notifications. Push is a good fit for local (stdio) servers and for clients that stay connected, and both describe her workstation. She lists push among the `delivery` modes of the build event type, because a client can use only a mode that the event type lists. If the stream drops, the client resubscribes with its last stored cursor.